ES256 is the only signing algorithm used for Claude Tag identity tokens, the JWTs that Claude presents to gateways, cloud providers, and authorization servers connected through Federated agent access. A verifier reads the algorithm from the token's `alg` value and should accept that one choice alone. Any other `alg` is grounds for rejection, and this explicitly covers `none`.